Identical results came from two very different token ceilings on August 26, 2026. Anthropic ran Claude Fable 5.1 at default effort once with turns limited to 16,384 tokens and once with turns limited to 64,000, and both runs finished with 94 problems solved out of 100. Do not set that figure against scores on the 482-problem set from which the 100 were drawn by stratification, since the two are not comparable. The problems came from SWE-bench Pro, used here to measure output caps.